# Troubleshooting PreModelSwitch hooks in Claude Code

`PreModelSwitch` hooks run before a requested model switch and require Claude Code v2.1.251 or later. A hook's matcher is the pattern that decides which target models trigger it.

**The model changed and the hook never ran.**
Check who made the switch. Claude Code skips PreModelSwitch for changes it makes by itself, such as an automatic model fallback or restoring the model on session resume. Only `PostModelSwitch` hooks see those. PreModelSwitch does run for these requests:

* `/model <name>` and the `/model` picker
* The `Option+P` or `Alt+P` model picker
* The Model setting in `/config`
* Turning on fast mode, when doing so changes the session's model
* A `set_model` request, or a model change in an `apply_flag_settings` request, from an Agent SDK host or Remote Control

**It is unclear which spelling the matcher needs.**
Use the canonical name of the model being switched to, because that is what Claude Code compares, with any `[1m]` suffix ignored. Aliases such as `opus`, dated model IDs and provider-specific IDs such as Amazon Bedrock ones resolve to a canonical name first. The matcher `claude-opus-5` therefore catches every way of writing Opus 5.

**One name is not enough.**
Besides an exact name, a matcher accepts a list separated by `|`, such as `claude-opus-4-6|claude-opus-5`, or a regular expression such as `.*opus.*`.

**The hook ran for a model the matcher doesn't mention.**
This is expected when no canonical name can be found for the target, for example a custom model ID that only your LLM gateway knows. Claude Code then runs all PreModelSwitch hooks regardless of matcher. Make a blocking hook read `to_model` from its input and decide from that value.